**Decision guide: picking a task for the end-to-end 4D workflow exercise**

In Claude Academy's AI Fluency for K-12 Educators course, the 8-minute lesson "Tying it all together" uses its video to take a real teaching task through a full 4D workflow, meaning Delegation, Description, Discernment, and Diligence used together from beginning to end. The lesson's exercise then asks you to do the same. It has three parts (choose your task, run the full workflow, and debrief), and it aims at a finished, usable output that you own along with a record of your route to it. These questions cover the first part.

**Is the task real and your own?** Choose from your actual workload. Ordinary duties are fair candidates, because the course teaches that the whole workflow applies to everyday work. With good use, the four Ds turn invisible and feel like the way you work.

**Is it substantive?** If the task is trivial, choose another one.

**When is it due?** The exercise calls for something due in the next week or two.

**Might AI genuinely help?** If it would not, the task does not fit.

**Can you describe the finish line and divide the work?** Note what "done" looks like, then list the parts that AI can help with and the parts that stay with you.

**Is the material ready?** Do not begin until you have confirmed that any student, staff, or personnel data has been stripped out and that the tool you picked is appropriate.